**Finding which connector tool Cowork called**

An administrator on a Team or Enterprise plan who wants the name of the MCP server and tool behind a Cowork call should parse `tool_parameters` on the `tool_result` OpenTelemetry event. That JSON string includes `mcp_server_name` and `mcp_tool_name`, but it may be missing unless content capture includes `toolDetails`. The `tool_name` field doesn't answer the question, because connectors and other MCP server tools appear there as the literal `mcp_tool`. A different name shows only when the MCP tool replaces a built-in one, such as `Bash`, and adopts its name.